**Decision guide: which context should the litigation-legal plugin load?**

The `matter-workspace` skill in Anthropic's claude-for-legal repository separates client work into folders under `matters/`, each named by a slug. Two lines in the practice-level CLAUDE.md, `Active matter:` and `Cross-matter context:`, govern what the litigation-legal plugin's skills work from.

**Are you unsure which matter is active?** Run `/litigation-legal:matter-workspace list`. The skill directs Claude to read every `matters/*/matter.md`, pull the status from its front-matter or first few lines, and print a six-column table: Slug, Client, Matter type, Status, Opened, Active. Look for the `*`, which flags the active matter. Closed matters, if there are any, are grouped under "Archived".

**Is the task confined to one matter?** Leave `Cross-matter context:` at its default of `off`. According to the skill, work in one matter then never touches another matter's files, and that rule is the confidentiality guarantee behind the setting.

**Does the task compare several matters?** Two conditions must both hold. The flag has to be `on`, and you have to ask explicitly for the cross-matter view, for example by requesting a comparison of liability-cap positions across recent vendor matters. Enabling the flag alone changes nothing in ordinary use, because the default remains loading just the active matter.

**Does the task belong to no matter at all?** Detach with this command:

```
/litigation-legal:matter-workspace none
```

It sets the `Active matter:` line to `none — practice-level context only`, and the skill requires Claude to confirm this with you.